Mira maintains a messaging server and suspects that some messages get handled sooner in a connection than the protocol allows. She wants a systematic way to find those cases.

The early reachability audit, stage 2 of the attack-surface-analysis skill in the Claude Security plugin for Claude Code, addresses this in step 4. For every message or input type, it sets two states side by side: the earliest state at which the implementation processes the message, and the earliest state at which the required ordering permits it. Every gap between the two is a finding.

The implemented state machine is recovered from the code. The required ordering comes from a specification section or another intent source, never from the dispatch guards being tested, because a missing guard must not erase the requirement it fails to enforce.